**Q: Drafting our on-call runbook. What should it say for 429 and 503 from the Safety Cases API?**

Start with the general rule: for either status, retry the request later. On Claude Platform on AWS or Claude Models on Google Cloud (Anthropic managed), add that message reads (requests to read a flagged message) should stay within their rate limit.

Then add a branch for a message read that keeps returning 503. If the workspace has a customer-managed key, check that key. If the message remains unreadable, investigate it another way: through its Transcript, if the workspace has a Case bucket, or through your own logs when there's no Transcript.